**Tracing a Cowork tool call back to its model response**

To learn which model response produced a tool call, an organization using Cowork's OpenTelemetry export (Team and Enterprise plans) can look for an API request identifier on the permission decision event. Claude Desktop sends this identifier from version 4.16336.0 onward. Even on those versions there are two cases without a value: no model response contained the call, or the response that did has no request ID. The identifier is the `request_id` attribute of `tool_decision`.